**My Zoom app stores the meeting UUID once at startup. I figure that's still fine to reuse after a user moves into a breakout room. Right?**

No, fetch it again. The Zoom Apps SDK events reference in the partner-built Zoom plugin for Claude lists `onBreakoutRoomChange`, which fires when the user moves between breakout rooms. Its example handler says to re-fetch the meeting UUID and the state for the new room, so both should be refreshed at that point.

```javascript
zoomSdk.addEventListener('onBreakoutRoomChange', (event) => {
  // Re-fetch meeting UUID and state for new room
});
```

As with every Zoom Apps SDK event, `onBreakoutRoomChange` must be named in the `capabilities` array of `zoomSdk.config()`, and the listener is attached after that call succeeds.